`api_error` (HTTP 500) and `overloaded_error` (HTTP 529) are the two Claude API error types that are retryable without exception. The first reports an Anthropic service issue, and the second says that the API is temporarily overloaded. A third type, `rate_limit_error` (HTTP 429), is retryable too, unless the 429 comes from a spend cap. The remaining codes, 400, 401, 402, 403, 404 and 413, are all marked as not retryable.